After switching her agent to a different model, Ingrid noticed that the progress checklist in her app stayed empty. Nothing in her rendering code had changed.

The checklist drew on Claude Code's task-tracking tools: `TodoWrite`, `TaskCreate`, `TaskGet`, `TaskUpdate` and `TaskList`. In Claude Code v2.1.268 and later, which the TypeScript Agent SDK bundles from v0.3.268, these tools are available by default only on Claude Opus 4.7, Claude Sonnet 4.6, Claude Haiku 4.5 and earlier models. On any other model they aren't available unless you opt in, and that includes model IDs that Claude Code doesn't recognize.

Ingrid should compare her SDK version and model against those conditions. If she is on v0.3.268 or later with a model outside the default set, she can either opt in to the tools or return to a model such as Claude Sonnet 4.6, where they are on by default.